The NIH/FDA protocol template in Anthropic's clinical-trial-protocol skill directs further details of unanticipated problem (UP) reporting to a MOP or SOP (manual of procedures or standard operating procedure). According to Section 8.4.2, that document should include a description and a flow chart of when events are reported to oversight groups and to regulatory groups. The template's examples of oversight groups are a DSMB (data and safety monitoring board), a safety monitoring committee and an independent safety monitor. The MOP or SOP should also say which study staff are responsible for completing and signing off on the UP report forms.